Why does one import out of forty break? A developer of a message-queue client in Go watches the agent fetch everything hosted on GitHub, then stall on an indirect dependency published under a small vendor's own domain.

In a Claude Managed Agents (beta) cloud sandbox with `limited` networking, the module's host decides the outcome. `proxy.golang.org` and `sum.golang.org` fully serve most modules whose host is a well-known public one, such as `github.com`, `golang.org` or `k8s.io`. Anthropic maintains that list of module hosts, and `allowed_hosts` has no effect on it.

Any other module, dependencies included, gets narrower service. The proxy returns only versions it has already cached. The checksum service `sum.golang.org` answers with a 404 error, so Go cannot add the module to `go.sum`. A version already recorded in `go.sum` needs no checksum lookup. The `GOPRIVATE` and `GONOSUMDB` settings work around these limits, but they skip that verification and suit only trusted hosts.